**Which folder should I be in, and what do I type, to have Claude Code generate the customer ZDR eligibility code?**

Run `claude update` first. Then, in the repository that builds your requests, give Claude Code this prompt:

```text
/claude-api customer-zdr-eligibility
```

Claude Code then writes the code that checks which of your end customers are eligible for zero data retention (ZDR). Three setups prevent the prompt from working: Claude Code running through a cloud platform, Claude Code running through a Claude apps gateway, and telemetry being turned off. While you work, keep the real data out of the session. Don't paste end-customer names or Anthropic's eligibility list into Claude Code.